An audit of an organization's API keys may need to separate keys that will stop working at a set time from keys that have no end date. The Claude Admin API provides that distinction on each key in its response: an expiring key carries its expiration time, and a key without an expiration carries `null` in the same place. The field to read is `expires_at`.